Eight parts make up a preflight pass on a Zoom Meeting SDK integration for iOS. It opens with the integration surface and the required credentials, continues with lifecycle order and event/state handling, and then covers cleanup and upgrade posture. Quick probes, a fast decision tree and source checkpoints come last. This sequence is the one laid out in the Meeting SDK iOS 5-Minute Preflight Runbook, which ships with the partner-built Zoom plugin for Claude and is intended for use before deep debugging.